Marisol, a bookkeeper, hit her Claude plan's usage limit earlier in the week than she used to. It puzzled her, because she had sent only a handful of messages.

She had recently set up Claude Duet (research preview), a proactive agent that runs on her Claude account and keeps working when she's away. Claude Duet draws on her plan's limits, and that includes work she doesn't directly trigger. Background activity such as the morning brief on her email and calendar and the check-ins on her connected apps counts as well. As a result, a person may reach the limits sooner than with chat alone.

Task size also plays a part. Building a financial model or a deck takes more model turns and background work, so it uses more of the limits than a quick request. For pricing and usage limit details, Marisol can read the help center.